**Decision Guide: Finding the Relevant OpenSEO Tool Group**

OpenSEO is a search engine optimization (SEO) plugin in the Claude marketplace. Its listing says that it is approachable for entrepreneurs attempting SEO for the first time and powerful enough to grow with users as they learn. A newcomer can narrow the tool list by matching a subject to the tool names.

**If the subject is a site audit,** meaning a review of a website for problems, three tools apply: `get_audit_status`, `get_audit_pages` and `get_audit_issues`.

**When the question concerns backlinks,** the links that other websites point at a site, the two candidates are `get_backlinks_profile` and `get_backlinks_overview`.

**For competitors or a domain,** the listing offers `find_serp_competitors`, where SERP means search engine results page, along with `get_domain_overview` and `get_domain_keyword_suggestions`.

**Questions about a business** correspond to `get_business_profile`, `get_business_reviews` and `get_business_updates`.

**Where Google Analytics data is needed,** OpenSEO lists nine tools, grouped here by name:

- Organic (unpaid search) traffic is named in `get_google_analytics_organic_overview` and `get_google_analytics_organic_landing_pages`.
- Audience and acquisition are named in `get_google_analytics_audience_breakdown` and `get_google_analytics_traffic_acquisition`.
- Performance is named in `get_google_analytics_page_performance` and `get_google_analytics_ecommerce_performance`.
- Events and site search are named in `get_google_analytics_key_events` and `get_google_analytics_site_search`.
- Measurement health is named in `get_google_analytics_measurement_health`.

As an example, a first-time user who wants to see problems from an audit and then look at competing sites in search results would look to `get_audit_issues` and `find_serp_competitors`.